**Q: My app has web routes, an MCP server and some queue workers. Am I right that the `arcjet` skill in the Arcjet plugin for Claude handles all three?**

That's right. The `arcjet` skill, part of the Arcjet plugin in the Claude marketplace, adds Arcjet security protection to five kinds of code: HTTP routes, AI agent tool calls, MCP servers, background jobs and queue workers. Your routes, server and workers are all on that list. The protections it covers include rate limiting, bot detection, email validation and prompt injection. It is also the skill that the plugin's listing tells you to use in place of the three deprecated skills, `add-ai-protection`, `add-guard-protection` and `add-request-protection`.